Show preview is the choice that displays a preview of certain files in Cowork tasks on the user's computer. Claude Desktop v18.19841.1 (2026-12-01) changed some HTML, SVG and React files in those tasks to show as code until the user chose Show preview. The change covered some files of those types, not all of them.